**Input schema size limit for app tools**

The input schema of an app tool, a tool that an MCP App registers in its view for Claude to call, can be up to 64 KiB as JSON and can be nested up to 32 levels. Exceeding the limit has two effects. Claude receives an empty object schema for that tool in place of the one you wrote. The user also doesn't see **Always allow** in the approval prompt for the tool.